**tldraw on the Claude marketplace: an overview**

tldraw is one of the entries on the Claude marketplace, found at claude.com/marketplace/plugins/tldraw. Its tagline reads "Let Claude sketch, draw, and diagram with you," and the page carries an "Add to Claude" link that opens in a new tab. The stated purpose is to let a person draw and diagram while working, using tldraw and Claude together.

The listing describes two sides of the collaboration. On the first side, Claude produces visuals on request. A user may ask for any of four kinds of drawing that the listing names, and the listing says the drawing then appears:

- a flowchart
- an architecture diagram
- a wireframe
- a mind map

On the second side, the user changes what was drawn. According to the tldraw listing, the AI sees those edits in real time. It can then do one of three things with them: build on the changes, refine them, or take them as a starting point for other tasks.

Taken together, these claims describe a drawing that both parties work on. Claude makes a first version when asked, the person edits it, and the AI responds to the edited version. The word "with" in the tagline matches this description, since the listing presents the drawing as shared work between the user and Claude.